Listeners of a community radio station heard dead air after its scheduling agent saved a slot with no track list. The agent streams from Claude Opus 5.6 with strict tool use (`strict: true`, which holds tool inputs to their schemas) and executes any `tool_use` block found in the SDK stream helper's final message.

Finding such a block is not enough. That final message can end with a `tool_use` block whose input is incomplete. On Claude Opus 5.6 and Claude Sonnet 5.6, a response with `stop_reason: "schema_enforcement_failed"` holds calls that must not run. Run tools only when `stop_reason` is `tool_use`, and on a stream only after the `message_stop` event.

Teams that rely on the Claude SDK's tool runner (beta) should update the SDK, since older runners can execute the incomplete call. Some methods, such as `generate_tool_call_response()` / `generateToolResponse()`, still run it in current releases.